**We're adding Zoom Contact Center to an existing Android app and my teammate says there are getter methods for each kind of service. Which ones exist?**

The Zoom plugin for Claude, in the `partner-built` folder of anthropics/knowledge-work-plugins, includes an Android reference map that indexes the Zoom Contact Center Android SDK. It calls these getters the "service factory" methods and lists four:

```
getZoomCCChatService()
getZoomCCVideoService()
getZoomCCZVAService()
getZoomCCScheduledCallbackService()
```

Each is shown without arguments. Three of the names match core types in the map: `ZoomCCChatService`, `ZoomCCVideoService` and `ZoomCCScheduledCallbackService`. The remaining one, `getZoomCCZVAService()`, has no similarly named entry in the map's list of core types.